**Q: If I build on the Zoom plugin's reconnecting WebSocket class, I just override one method to process incoming events, correct? What does it receive?**

Correct. In the `ReconnectingWebSocket` example from the Zoom plugin's WebSocket guide in Anthropic's knowledge-work-plugins repository, the method to override is `handleMessage(event)`. Each incoming message is parsed with `JSON.parse` before it is passed in, so the method receives the parsed message. The default version reads two fields, `event.event` and `event.payload`, and logs them.

```javascript
this.ws.on('message', (data) => {
  this.handleMessage(JSON.parse(data));
});
```

```javascript
handleMessage(event) {
  // Override this method to handle events
  console.log('Event:', event.event, event.payload);
}
```

Your replacement handler can read the same two fields.